**Q: Our team builds with Unbounce's AI Builder, and I gather the Unbounce Landing Page Builder plugin for Claude has a skill for those pages. Is that correct, and which tools does it cover?**

That is correct. The skill is `mcp-ai-builder-authoring`, and it explains how to build or edit an Unbounce AI Builder v1 page through Unbounce MCP, the tools that the plugin works through. The tools that its description names include:

- `get_ai_builder_catalog`
- `create_ai_builder_page`
- `get_ai_builder_document`
- `edit_ai_builder_page`
- `create_ai_builder_variant`

Note the version in its scope: the skill is described for AI Builder v1 pages. Authoring a Classic Unbounce landing page from HTML/CSS/JS belongs to a different skill in the same plugin, `mcp-page-authoring`.